**Is a valid signature enough when our LLM gateway accepts Claude Code sign-in tokens?**

*I maintain the gateway. It verifies that tokens come from our identity provider and stops there.*

Check more than that. For company-account sign-in (Claude Code v2.1.347 or later), the gateway should verify four things on every token: signature, issuer, expiry, and audience, which is the `aud` claim. The audience check is what shuts out tokens your provider issued for other applications. For an ID token, allow only Claude Code's client ID, plus Claude Desktop's client ID if the gateway serves both apps. If you have switched Claude Code to sending an access token, allow only the audience assigned to your gateway.